`IZoomVideoSDKSession` is the session object of the Zoom Video SDK for Windows, obtained by calling `sdk->getSessionInfo()`. It returns participants in three ways: `getMyself()` gives the current user, `getSessionHost()` gives the host, both as `IZoomVideoSDKUser*`, and `getRemoteUsers()` gives all remote users as `IVideoSDKVector<IZoomVideoSDKUser*>*`. The methods `getSessionName()`, `getSessionID()` and `getSessionPassword()` each return a `const zchar_t*` string, as listed in the Zoom plugin's Windows API reference.

```cpp
IZoomVideoSDKSession* session = sdk->getSessionInfo();
IZoomVideoSDKUser* me = session->getMyself();
IZoomVideoSDKUser* host = session->getSessionHost();
IVideoSDKVector<IZoomVideoSDKUser*>* others = session->getRemoteUsers();
```